Marisol runs IT for a regional architecture firm on Claude Enterprise. She keeps a spreadsheet of which teams are supposed to have the firm's drawing-review Plugin, and it goes stale every few weeks. She wants to read the real answer from Claude instead.

The Plugins API has an endpoint for this, List Plugin Installation Settings. For an organization-owned Plugin it lists the installation settings, which say which members the Plugin is for:

```
GET /v1/organizations/plugins/{plugin_id}/installation_settings
```

Marisol replaces `{plugin_id}` with the Plugin's ID, which is prefixed `plugin_`, as in `plugin_01JyHfbRkZvD1gW7oTqXc3Ne`. The most recently created settings come first in the results. The Plugins API is available to Claude Enterprise organizations only, and not to Claude Platform (Claude Console) organizations or organizations with HIPAA readiness enabled.